A paralegal gets a message from IT saying that Claude Desktop is now managed through the Enterprise Admin Console and that the last step is his. On his machine the app was set up by hand in its own configuration window, and it still looks the way it did before.

The final migration step is for users to sign in to Claude with their work email address and restart the app. A device that was configured in the app needs one more action: the user signs out and chooses the Anthropic sign-in option.

So he signs out, picks the Anthropic sign-in option, signs in with his work email address, and restarts Claude Desktop. If his administrator has automatic import on, the app copies his earlier work on the same device at that next start, so it appears under the organization.